Haiku contributes two model IDs and Sonnet four to the set that supports structured outputs, the stable Claude Platform feature under which a response follows the JSON schema included in the request.

- Haiku: `claude-haiku-5-5`, `claude-haiku-4-5-20251001`
- Sonnet: `claude-sonnet-4-6`, `claude-sonnet-5`, `claude-sonnet-5-5`, `claude-sonnet-5-6`

The older Haiku ID carries a date suffix, and none of the four Sonnet IDs does.